An invoice, payment or pricing question goes to billing/finance, while a bug, custom configuration or technical root cause goes to engineering. Terms, privacy, security and regulatory matters belong with legal/compliance; roadmap, feature and capability questions with the product team; technical or domain-specific questions with a subject matter expert; and exceptions, strategic decisions or high-stakes situations with leadership. This routing is the Escalation Path given in the `/customer-research` skill of the customer-support plugin, published in Anthropic's knowledge-work-plugins repository.